**Q: When listing plugin versions through the Claude Plugins API, can I see who created each one, what's inside it and how its scan came out?**

An example List Plugin Versions response (`GET /v1/organizations/plugins/{plugin_id}/versions`, Claude Enterprise only) shows three nested fields on a PluginVersion for this. Entries in `components` have `name`, `description` and `type`. The `content_scan` object has `status`, `assessment` and `reason`. The `created_by` object has `type`, `user_id` and `email_address`. Here is that part of the example:

```json
{
  "components": [
    {
      "description": "description",
      "name": "review-pr",
      "type": "skill"
    }
  ],
  "content_scan": {
    "assessment": "warn",
    "reason": "credential_exposure",
    "status": "completed"
  },
  "created_by": {
    "email_address": "user@example.com",
    "type": "user_actor",
    "user_id": "user_01WxYzAbCdEfGhJkMnPqRsTu"
  }
}
```

Values such as "skill", "warn" and "user_actor" are sample values from that one response.